Chat messages in a gaming community often start with a mention like `@username`, and a developer testing a moderation bot wants to send one to Claude unchanged. In the `ant` CLI, though, a leading `@` in a stdin document or a structured flag value such as `--message` marks a file reference.

Escaping the `@` sends it as text. Which escape applies is decided by the quotes in the YAML or JSON itself; the shell's quotes don't count.

- Double quotes, in YAML or JSON: `"\\@username"`
- Single quotes or no quotes, in YAML: `\@username`

Below, the shell's quotes are single, but the value is double-quoted, so it takes two backslashes:

```bash
ant messages create \
  --model claude-opus-5-6 \
  --max-tokens 1024 \
  --message '{role: user, content: [{type: text, text: "\\@username"}]}'
```